When Canva generation has to halt, the business owner chooses among three options: cut to 1 candidate design per remaining row, pause and resume in 60 minutes, or stop and proceed to captions using the designs already made. Claude reaches that point, with no retry and a progress report, after any `quota_exceeded` or daily-cap error or a second rate-limit hit in one session. Only the session's first hit gets a retry, once, for the affected candidate after a 60-second wait. This is the back-off pattern for `RATE_LIMIT_EXCEEDED` in canva-creator, a skill in Anthropic's small-business plugin.